Four separate config variables hold the details of an encryption key at an amateur-astronomy app: project, region, key ring and key name, all from Google Cloud. The developer drafted a dictionary with one entry per variable to register the key with Claude Platform.

The Admin API expects those parts joined into a single string. For a customer-managed encryption key (CMEK) in Google Cloud KMS, `provider_config` carries `"type": "gcp"` and a `key_name` containing the full key resource name, starting with `projects/`. With the Python SDK:

```python
client = anthropic.Anthropic()

external_key = client.organization.external_keys.create(
    display_name="stargazer-key",
    geo="us",
    provider_config={
        "type": "gcp",
        "key_name": "projects/<your-project-id>/locations/<region>/keyRings/<your-keyring-name>/cryptoKeys/<your-key-name>",
    },
)
```

Her four values slot into the four placeholders. These steps apply to Claude Platform. Claude Models on Google Cloud (Anthropic managed) has separate CMEK setup steps.